**`auto_include_builtin_models` and `enforceAvailableModels` in Claude Code 2.1.354**

`auto_include_builtin_models`, an option of the Claude apps gateway, left out Opus 5.6 and Sonnet 5.6 as of Claude Code 2.1.354 (December 21, 2026). The gateway stayed on the 5.5 models and refused the 5.6 models until an admin listed them under `models`.

`enforceAvailableModels` changed in the same release. When the list allows the previous default model but not the new one, it now keeps the previous default. Before the change, it took the first entry in the list.